**Glossary: the loading vocabulary of Agent Skills**

Agent Skills are reusable, filesystem-based packages of instructions, code and reference material that Claude uses automatically when they are relevant. The feature is stable on the Claude API and on supported models such as `claude-opus-5-5` and `claude-sonnet-5-5`.

**Progressive disclosure.** Claude brings a Skill into its context window in stages: metadata at startup, the instructions in `SKILL.md` once the Skill triggers, and bundled files when a task calls for them. At any moment, the window holds only relevant content.

**Level 1, metadata.** This level is the `name` and `description` in the YAML frontmatter of `SKILL.md`. It is always loaded at startup and takes about 100 tokens per Skill.

**Level 2, instructions.** The body of `SKILL.md` makes up this level. It loads when the Skill is triggered and takes under 5k tokens.

**Level 3+, bundled files.** Everything else in the Skill's directory belongs here and costs no tokens until Claude accesses it. Three content types live at this level.

**Additional instructions.** Extra Markdown files carry specialized guidance and workflows that go beyond the main `SKILL.md`. Examples are `FORMS.md`, a guide to filling forms, and `REFERENCE.md`, a detailed API reference. Instructions are the type to pick for flexible guidance.

**Code.** Executable scripts such as `fill_form.py` or `validate.py` give Claude deterministic operations. Claude runs them using bash without loading their code into context. Their strength is reliability.

**Resources.** Database schemas, API documentation, templates and examples serve factual lookup. Such a file enters the context at the moment Claude reads it, and no earlier.